Searching PyPI for an instrumentation package whose name ends in `-httpx2` is the first idea of a developer running a warehouse picking assistant. His monitoring patches `httpx`, and it stopped reporting Claude requests once the app moved to the `anthropic` Python SDK 1.x, which sends them through the fork `httpx2`.

Swapping packages is not the fix. The existing instrumentation works again once `httpx2.alias_httpx()` makes `import httpx` resolve to `httpx2`. The call has to come before the instrumentation library or `httpx` is imported, which means the top of the application's entry point:

```python
import httpx2

httpx2.alias_httpx()

# instrumentation imports and setup come after this
```

Mocking libraries that patch `httpx` are fixed by the same call. Any `*-httpx2` package name should be verified as a real, populated release before the project depends on it.